**Q: Client ID copied, credentials configured. What work is left before real users can log in through Sign in with Claude?**

Three stages follow the creation of your OAuth app in the Claude Console. First, write the code that sends users to Claude and signs them in. That code can sit in your app or website, or in your connector. Connector sign-up builds on the same steps that an app or website uses, so learn those first. Second, test the flow with test users, the only people who can sign in to a new app. Third, publish the app for Anthropic's review so that any Claude user can sign in.

Sign in with Claude is a beta service. Its endpoints, parameters, and behavior can change, and it might not be suitable for production use.